**`spawn-runner hook timed out after 60000ms`**

`spawn-runner hook timed out after 60000ms` is the spawn error a Claude Code self-hosted environment shows when the `spawn-runner` hook, which starts on-demand runners, waits until `--hook-timeout` ends and wrote nothing to stderr. If it did write to stderr, the stderr tail is shown instead. The number `60000` is your `--hook-timeout` in milliseconds. After 10 such requests in a row the session changes from **Queued** to **Failed**, and the orchestrator's log also gets a `timed out after` line. Self-hosted environments are in public beta on Team and Enterprise plans.